While looking at rain jackets that Claude found for her through the Shopping by Supraise plugin, a field surveyor spots one she likes and wonders where she chooses a medium in dark green and how she pays. Every product the plugin shows links to its own page on Supraise. That page is where she selects size or colour, and it is also where she pays. The accepted payment methods are a card, Apple Pay, Google Pay or her gift wallet on Supraise. She opens the jacket from the chat, sets the size and colour on its Supraise page, and completes the payment there with whichever of those methods she prefers.